Infor M3 is one of the two ERP (enterprise resource planning) options for the Claude for Manufacturing plugin, the other being Oracle NetSuite. It comes with a limit: M3 gives the plugin no standard cost, no quote history and no routings. The plugin's skills say so and use their fallbacks, which are covered in the file `shared/erp-connectors.md`.